**For my caching estimate I reused a cache-read discount I remembered from another Claude model. Same across models, isn't it?**

It isn't. The cache-read rate on the Claude API is a fraction of the base input price, and that fraction differs by model, so look it up on the Pricing page for the specific model you run. Check the other half of your estimate as well. Start from the measured `uncached_input_tokens`, then use a profile of your request-building code to isolate the input that is shared and byte-stable across requests, which is the would-be cached prefix. Unique per-request payload stays out because it can never cache. Re-bill the spend on that prefix at your model's cache-read rate to get the caching savings ceiling.